The backend of a recipe-planning app has run for a long time under an organization account that Anthropic set up to keep no request data. The developer wants to move to a newer model and wonders whether that old account setting limits the choice.

The setting is called zero data retention, and it matters here. Claude Opus 5.6 requires 30-day data retention unless Anthropic has authorized the organization to use that model with zero data retention. Before adopting Claude Opus 5.6, the team therefore needs either 30-day retention or that authorization from Anthropic.

Claude Sonnet 5.6 is the other route. It shares the remaining changes that came with Claude Opus 5.6, such as the history-editing check enforced for every account, but data retention isn't required for it. The meal-plan feature can move to Claude Sonnet 5.6 without meeting the 30-day condition.